The scorecard in the interview-prep skill rates each competency for a role on a consistent scale that runs 1-4. It includes clear descriptions of what each level looks like. The scorecard is one of four components of the interview plan that the skill, part of Anthropic's human-resources plugin in anthropics/knowledge-work-plugins, has Claude create.